A request to Anthropic is the step that makes the sign-up offer visible to people adding your connector in Claude. First you test with your listing, and then you ask for it to be switched on; until both have happened, it stays off for that listing. The feature in question, part of the signing in with Claude beta on Claude Platform, is the dialog box that offers **Continue with Claude**.